**Three shortcuts to refuse at the end of a cost search**

Late in an eval-driven effort to make a Claude-powered app cheaper at equal-or-better quality, three requests tend to sound reasonable. Each has a correct alternative.

**"The cases I looked at still pass, so approve the lower effort setting."** Individual cases cannot carry this decision, because the failures seen at reduced effort land on different cases in different runs. Approval requires aggregate non-inferiority, which means that the overall result at lower effort holds up against the current setting when measured over multiple eval runs.

**"The walk is over, but try two more combinations anyway."** The model×effort walk probes cells, each being one model paired with one effort level. After it has met its stopping condition, further probes made only "to be sure" are not part of the procedure. If the real question is about quality beyond the cells that were walked, the declared quality-reference cell answers it. That cell is the approved means of paying for information outside the walk.

**"The confirm failed, so use its results to tune another candidate."** The joint confirm is the closing run that tests the selected settings together against gates, the criteria that a configuration must pass. It has two outcomes:

| Joint confirm result | Action |
|---|---|
| Passes its gates | Ship the configuration |
| Fails | Report the best gated configuration honestly |

Searching again on the confirm data is not a third option. After a failure, the report says that the confirm failed and names the best configuration that did pass its gates.